**For cost modeling: do web search and web fetch both carry a per-call fee in Managed Agents sessions?**

Only web search does. A Claude Managed Agents (beta) session reports server-executed tool requests, for pricing, in `usage.server_tool_use`:

```json
"server_tool_use": {
  "web_search_requests": 3,
  "web_fetch_requests": 0
}
```

Web search requests, counted in `web_search_requests`, are priced into the session's list cost per request. Web fetch requests have no per-request charge and aren't metered, so `web_fetch_requests` reads `0` even when the agent fetched pages. Put a per-request line in your model for search and none for fetch, and don't use `web_fetch_requests` to measure how often fetch ran.